**Downloading assets, backups and archives**

Downloading a media asset, downloading an asset backup and generating an archive each have a matching tool on one Claude marketplace listing. In that order, the tool names are `download-asset`, `download-asset-backup` and `generate-archive`. They come with the Cloudinary connector, whose MCP (Model Context Protocol) servers, according to the listing, let users upload, manage, transform and analyze media assets.